Cloud sessions in Claude Code offer three permission modes, the settings that control what Claude does without asking: Accept edits, Plan, and Auto. Bypass permissions isn't available in a cloud session. Auto is listed unless your organization turns it off. On claude.ai/code it can also be grayed out, which happens when the selected model doesn't support auto mode.